Security posture events, carried in the Compliance API Activity Feed, tell a security team who accepted which risk, when, and until when. An accepted risk is a person's recorded statement in claude.ai Security posture that a recommended control is not in place and that the organization accepts the risk. For the risks in effect, the place to look is the current results returned by the Compliance API endpoint, which also support dashboards and the verification of stored events.